**Teaching a workshop tomorrow and I want to demo Claude making a presentation live from a Python notebook. What should the cell contain?**

A single Messages API call to Claude Opus 5.6 with Anthropic's pre-built `pptx` Agent Skill does it:

```python
response = client.messages.create(
    model="claude-opus-5-6", max_tokens=16000,
    container={"skills": [{"type": "anthropic", "skill_id": "pptx", "version": "latest"}]},
    tools=[{"type": "code_execution_20260521", "name": "code_execution"}],
    messages=[{"role": "user", "content": "Create a 3-slide presentation on X"}],
)
```

Point out three things to your class. The `container` argument selects the skill, a bundle of instructions and files that Claude loads when relevant. The code execution tool is required because the skill runs through it. And no beta header appears anywhere. The `.pptx` is written inside the container, so finish the demo by passing the file ID from `response` to `client.files.download(file_id)`.